Configuration-based activation, a pattern from the plugin-dev hook-development skill, lets a config file decide whether a Claude Code hook does its work. If the file exists, the script uses `jq` to read `strictMode` and runs `exit 0` to skip whenever the value is not "true". In every other case, including when the file is absent, the hook logic runs.

```bash
#!/bin/bash
# Check configuration for activation
CONFIG_FILE="$CLAUDE_PROJECT_DIR/.claude/plugin-config.json"

if [ -f "$CONFIG_FILE" ]; then
  enabled=$(jq -r '.strictMode // false' "$CONFIG_FILE")
  if [ "$enabled" != "true" ]; then
    exit 0  # Not enabled, skip
  fi
fi

# Enabled, run hook logic
input=$(cat)
# ... hook logic ...
```